**Code review: a test tracker written as prose**

*Context:* a coding agent on a current Claude model (Claude 4.6 or later, or Claude Haiku 4.5) works on one task over several context windows. The pull request adds this file for test status:

```text
auth works, users broken, haven't gotten to the API yet
```

**Comment 1: wrong format for this data.** Test results and task status are structured information. Keep them in JSON or a similar structured format, which makes the schema requirements explicit to Claude. Loose text is a good fit for general progress notes and context, so sentences like this one belong in a notes file such as `progress.txt`.

**Comment 2: suggested replacement, `tests.json`.**

```json
{
  "tests": [
    { "id": 1, "name": "authentication_flow", "status": "passing" },
    { "id": 2, "name": "user_management", "status": "failing" },
    { "id": 3, "name": "api_endpoints", "status": "not_started" }
  ],
  "total": 200,
  "passing": 150,
  "failing": 25,
  "not_started": 25
}
```

Every entry in the `tests` array carries an `id`, a `name`, and a `status` of `passing`, `failing`, or `not_started`. The four counts at the end summarize the suite.

**Comment 3: timing.** The agent's prompt asks for tests after each feature is built. Reverse that order. Having Claude create the tests before it starts the work, and track them in a structured file, improves its ability to keep iterating over the long term.

**Comment 4: missing reminder.** Nothing in the prompt protects the tests. Add a line on their importance:

```text
It is unacceptable to remove or edit tests because this could lead to missing or buggy functionality.
```